Who decides how Claude's pre-answer reasoning is configured: the developer or the platform? That depends on the product. If the developer wants a request field for it, the product is the Messages API, where `thinking` is exposed and the feature starts out enabled by default. If the platform chooses the configuration and never turns reasoning off, the product is Managed Agents. The feature is called thinking in both places.